**Which Claude Admin API endpoints are Enterprise-only? And are IP allowlists among them?**

IP allowlists are not. The IP allowlist endpoints are in beta and are open to both Claude Enterprise and Claude Console organizations.

These are limited to Claude Enterprise (claude.ai) organizations:

- Groups
- Custom-role reads
- Claude Academy enrollments
- The Spend Limits API
- The Plugins API

Three more are Enterprise-only and also in beta:

- The Claude Tag API
- The project tag endpoints
- The Claude Code Managed Settings API

A Claude Console organization can therefore use IP allowlists but nothing on either list. Enterprise organizations call the Admin API with an Enterprise Admin API key created in claude.ai.